A product operations lead is planning a one-month pilot of Claude in Slack and wants to multiply expected tasks by a cost per task. That number isn't available, because there is no published per-task cost guidance for Claude Tag.

The workable method is to observe and adjust. She sets a spend limit, the monthly cap on Claude Tag usage, at an amount she's comfortable with for the first month. Then she watches the per-channel usage breakdown at `claude.ai/admin-settings/usage/claude-tag` and changes the limit as needed.

One case needs a different view. If a promotional credit covers the pilot's usage, that breakdown shows $0.00. She should then watch the **List price** column of the **Spend by channel** table at `claude.ai/analytics/claude-tag`.